"Available but not covered" is a category under the unified HIPAA configuration on Claude Enterprise plans: features that work but fall outside the Business Associate Agreement (BAA). Keep protected health information (PHI) out of them even after an Owner turns them on. They include connectors and MCP servers (including the GitHub integration), Ask your org, plugins, desktop extensions, Claude in Chrome, network access from code execution or cloud sessions, external websites, new artifacts, Claude for Microsoft 365, Claude Design, Claude Science, Computer access, and any beta or research preview feature not marked covered.